**I'm new to this and put my Zoom Meeting SDK demo on GitHub Pages, where I can't set headers. Am I stuck without SharedArrayBuffer?**

You aren't stuck. For platforms that don't allow custom headers, such as GitHub Pages, the Meeting SDK Web reference in the partner-built Zoom plugin (Anthropic's knowledge-work-plugins repository) enables SharedArrayBuffer, the shared-memory web API, with a service worker. Use the coi-serviceworker project at github.com/gzuidhof/coi-serviceworker. Place `coi-serviceworker.js` in your root directory and load it before any other scripts:

```html
<!-- Add before any other scripts -->
<script src="coi-serviceworker.js"></script>
```

This works on static hosting without header control, but it adds slight overhead and requires service worker support.